**Q: We're short on time. Can I serve the chart that /claim-chart produces as our infringement contentions?**

No. The patent-mode guardrails of the `/claim-chart` skill in Anthropic's claude-for-legal repository say: "A chart out of this skill is a draft, not a contention." The reason given is Rule 11 and the Patent Local Rules, under which infringement and invalidity contentions require a reasonable inquiry and a non-frivolous basis. The point holds for invalidity charts as much as for infringement charts. It matches the stance of the litigation-legal plugin that contains the skill, whose README describes every output as a draft for attorney review, with a lawyer reviewing, verifying and deciding.